**Separating two similar tools through their descriptions**

When two tools both escalate a case, their descriptions can carry the exact conditions that distinguish them. In the Claude Cookbook's Cost Optimization example for the Claude API, a fraud score of 6 or higher, or a mandatory trigger from Section 5.2 of the fictional insurer's underwriting manual, is written into the description of `refer_to_siu`, the referral to the fraud unit. A score in the 3-5 band, or a payment that exceeds the adjuster's authority, appears in the description of `route_to_supervisor`. Both tools take a `claim_id` and a `reason`.